A library consortium's developer rewrote the guidance on the cataloguing toolset and expected the acquisitions channel's standing note to Claude to change along with it. The note is still there, word for word.

Two different texts are involved. Claude Tag lets a Slack channel or workspace have instructions of its own. A Bundle, which is a named set of access such as connectors, repositories and plugins, can carry optional instructions too. The Bundle's instructions are separate from the channel's or workspace's.

Which to edit depends on what the guidance is about. Advice for the cataloguing tools belongs on the Bundle, where every attached channel and workspace shares the same text. Advice for the acquisitions channel alone is given by changing Claude Tag settings. The Claude Tag API, used to update a Bundle's instructions, is a beta feature available only to Claude Enterprise organizations.